**Replacing a sleep call at the end of a short task**

Diego's Python webhook handler runs a quick Claude Agent SDK task that labels a pull request. Usage numbers rarely reached his OpenTelemetry collector, so he added a pause before exit and hoped for the best.

Shortening the export intervals fits better. The Claude Code CLI that the SDK runs sends metrics every 60 seconds and traces and logs every 5 seconds by default, so a brief task may end first. With all three intervals lowered, data reaches the collector while the task is still running:

```python
OTEL_ENV = {
    "CLAUDE_CODE_ENABLE_TELEMETRY": "1",
    "CLAUDE_CODE_ENHANCED_TELEMETRY_BETA": "1",  # traces are in beta
    "OTEL_TRACES_EXPORTER": "otlp",
    "OTEL_METRICS_EXPORTER": "otlp",
    "OTEL_LOGS_EXPORTER": "otlp",
    "OTEL_EXPORTER_OTLP_PROTOCOL": "http/protobuf",
    "OTEL_EXPORTER_OTLP_ENDPOINT": "https://collector.example.com:4318",
    "OTEL_METRIC_EXPORT_INTERVAL": "1000",
    "OTEL_LOGS_EXPORT_INTERVAL": "1000",
    "OTEL_TRACES_EXPORT_INTERVAL": "1000",
}
options = ClaudeAgentOptions(env=OTEL_ENV)
```

Anything still buffered is lost if the process is killed before the CLI shuts down.